Oskar's team compiles with `skipLibCheck` disabled. On an older branch pinned to an earlier TypeScript Agent SDK release, a check for cleared conversations fails to typecheck, and someone silenced it with a cast to `any`. The line in question narrows a message like this:

```typescript
if (message.type === "conversation_reset") {
  console.log(message.new_conversation_id);
}
```

The cause lies in the SDK's published typings. They declare `SDKConversationResetMessage`, the message emitted when a session's conversation is replaced without ending the session, in Claude Code v2.1.203 and later. Before v2.1.203, `SDKMessage` referenced the type without declaring it, so narrowing on `type === "conversation_reset"` failed to typecheck when `skipLibCheck` was disabled. The SDK version tracks the bundled Claude Code version by patch number, so Oskar upgrades the branch to an SDK release with patch number 203 or later and removes the cast.